**Making the next sign-in recognizable**

A first Sign in with Claude (beta) sign-in should leave behind something that lets the app find the same account next time. Once the app has created a new account or settled on a matching existing one, it records the user's per-app identifier there and then begins its own session. Which account gets the identifier can't be decided merely by seeing which one the browser is logged in to. The value being recorded is the ID token's `sub` claim.